**`WebSearchToolResultErrorCode` in the Claude Messages API**

`WebSearchToolResultErrorCode` is the type in the Claude Messages API that lists the error codes for a web search tool result. It is a string enumeration with exactly six values, given here in the order that the API reference uses:

```
"invalid_tool_input"
"unavailable"
"max_uses_exceeded"
"too_many_requests"
"query_too_long"
"request_too_large"
```